An enterprise skill in Claude Code is a skill that an organization deploys to machines rather than one a user saves for themselves. Its file sits inside the managed settings directory at this relative path:

```text
.claude/skills/<skill-name>/SKILL.md
```

`SKILL.md` holds the instructions that Claude follows when the skill runs. Once the organization has deployed it to a machine, the enterprise skill loads for all users on that machine.